Wanting the widest coverage, an administrator named Ingrid at an engineering consultancy tells her test Claude apps gateway to mark everything for Bedrock's jailbreak filter. Soon even "rename this variable" gets blocked in Claude Code.

She had set `input_tagging: all_messages_and_system`, the value that puts Amazon Bedrock guardrail input tags on the system prompt and every message. With it, a filter that flags Claude Code's own system prompt can block requests. Amazon Bedrock's guidance for the prompt attacks filter is to tag user input so that the system prompt is excluded.

A value that follows that guidance tags text in `user` messages:

```yaml
    guardrail:
      id: gr-abc123
      version: "1"
      input_tagging: user_messages
```

Ingrid sets the same value on every `bedrock` upstream and restarts. The system prompt is then untagged, so she can't count on the guardrail to evaluate it. The key requires Claude Code v2.1.316 or later on the gateway server.